**Q: How do we figure out what our activation event should be?**

Compare retained users with churned users and look for actions the retained group took that the churned group did not. That is the method in the metrics-review skill of Anthropic's product-management plugin, which defines activation as the percentage of new users who reach the moment where they first experience the product's core value. The chosen event should be strongly predictive of long-term retention, and it should be achievable within the first session or first few days. The skill's examples are creating a first project, inviting a teammate, completing a first workflow and connecting an integration.